Bottlenecks in an illustrative monolithic trading system are traced to synchronous settlement, which runs directly after the order is inserted:

```java
    db.insert("INSERT INTO orders VALUES (?)", order);

    // Synchronous settlement causing bottlenecks
    Settlement settlement = settlementProcessor.process(order);
```

Earlier in the same method, `validateOrder(request)` checks the order, and the condition `risk.getVaR() > getAccountLimit(request.getAccountId())` rejects a trade whose VaR risk figure exceeds the account limit. All four concerns share one `@Transactional` method, `executeTrade`, in the `TradingSystemMonolith` class shown in Anthropic's Code Modernization Playbook.